**How much worker code your platform requires**

No worker code is necessary on the Claude API to serve a Claude Managed Agents self-hosted sandbox (beta), whereas Claude Models on Google Cloud (Anthropic managed) expects a worker you author against the Environments Work endpoints. A worker here means the process on your infrastructure that takes sessions from the queue and executes tool calls. Teams running on Cloudflare, Daytona or Modal can look to those providers' platform guides. Claude API users can take the prebuilt worker from the Go, Python or TypeScript SDK, or from the `ant` CLI as `ant beta:worker poll`.